**Troubleshooting custom Agent Skills on the Claude API**

A custom Agent Skill is a directory of instructions, scripts and resources that you upload, described by a `SKILL.md` file whose YAML frontmatter holds a `name` and a `description`. Skills run in the code execution container of a Messages API request. These checks cover common mistakes.

**A script cannot find the Skill's files.** Look at the path. Files are copied to `/skills/{skill-name}/`, so a path built from the `skill_01...` ID points to the wrong place. Use the `name` from `SKILL.md` for a custom Skill, or the Skill's name, such as `pptx`, for an Anthropic one.

**An upload's frontmatter may be invalid.** Test `name` against four rules: no more than 64 characters; only lowercase letters, numbers and hyphens; no XML tags; and neither reserved word, `anthropic` or `claude`. `Sales_Report` fails on its capitals and underscore. Then confirm that `description` has content, stays within 1,024 characters and includes no XML tags.

**The bundle may be too big.** The limit is 30 MB for all files together, measured before compression. A small zip archive can still exceed it once unpacked.

**A new version carries a different name.** The `name` in a new version's `SKILL.md` must match the Skill's existing name. Restore the original value and upload again.

**The request lists many Skills.** Count the entries in the `skills` list of the `container` parameter. One request accepts 20 at most.

**Old versions vanished after a cleanup.** Check whether someone ran `client.skills.delete(skill_id="skill_01AbCdEfGhIjKlMnOpQrStUv")` in the Python SDK. Deleting a Skill deletes all of its versions too.